# Editing `anthropic_federation_rule`: Four Arguments Compared

The `anthropic_federation_rule` resource in the Anthropic Terraform provider (public beta) binds an external OIDC identity to Anthropic and mints access tokens. Edits to its arguments have different consequences.

| Argument | Purpose | Effect of an edit |
|---|---|---|
| `issuer_id` | Tagged ID of the federation issuer | No in-place update is possible. A change destroys and re-creates the resource. |
| `workspace_id` | Workspace to enable the rule in | A change disables the rule in the old workspace. Removal leaves the rule's workspaces as they are. |
| `token_lifetime_seconds` | Lifetime of minted access tokens | Removal keeps the current value. |
| `deletion_protection` | Refusal to destroy or replace the rule | Setting it to `false` and applying that first permits either operation. |

**Removal does not undo a setting.** Dropping `token_lifetime_seconds` does not restore the default of 3600 seconds (1 hour). Its valid range is 60 to 86400, and minted tokens are capped at `max(60, min(this value, 2 × remaining assertion validity))` seconds. Dropping `workspace_id` disables nothing, and the argument is required unless `applies_to_all_workspaces` is `true`.

**Changing `workspace_id` moves the rule instead of extending it.** To keep the old workspace and gain another, use the `anthropic_federation_rule_workspace` resource.

**Two arguments interact.** A new `issuer_id` forces a replacement, and `deletion_protection`, which is `true` by default, makes Terraform refuse replacements as well as destroys. Both operations archive the rule. An issuer change on a default configuration therefore needs an earlier apply that sets `deletion_protection` to `false`.